**`error.details.unsupported` on a threaded request**

`error.details.unsupported` accompanies the 400 `thread_unsupported_request` and names the feature that can't be used with a message thread, the short-lived server-side conversation in beta on the Claude Messages API (header `message-threads-2026-08-12`). The field is not always present. A client responds either by removing the feature and keeping `thread`, or by dropping `thread` and sending the full conversation as an ordinary request. For a value the client doesn't recognize, the rule is to send without `thread`.